With no open connection to keep alive, a batched Claude request has room for longer runs of server tool use. The server-side agentic loop can go through more iterations within one turn in the Message Batches API than in a synchronous Messages API call. A batch turn can still be paused, and when that happens its result carries `stop_reason: "pause_turn"`.